**Every Claude Code hook is fully deterministic, right? That's the whole point of them?**

Only partly. The hook types include command, HTTP, mcp_tool, prompt and agent, and all of them are triggered deterministically when their event occurs. Execution is a separate matter. Command, HTTP and mcp_tool hooks also execute deterministically. Prompt and agent hooks do not: they rely on Claude's judgment, not a fixed set of rules, to produce their output. If you need both the trigger and the execution to be deterministic, use a command, HTTP or mcp_tool hook.